The quarterly review at a cosmetics brand turns up a gap: some Claude usage shows no product line in the report, and some shows a line that the team replaced. An analyst asks whether the labeling script is broken.

The labels are project tags, a beta feature with an Admin API, and a report can show a tag's previous value or no value for several reasons. Timing comes first. If the tag was changed recently, the analyst should check the report again later. If the change isn't recent, there are three causes to check:

- The usage came before the tag.
- The usage has no project.
- The project was upgraded.

The analyst can begin by comparing the date that each tag was set with the dates of the usage in question, then work through the other two causes.